**Q: More tools means a more capable agent, right? I was planning to give my Claude agent every tool I can think of.**

Go smaller. Agents built on Claude work best with a small number of simple, well-defined tools, each with a clear purpose.

Claude Code and Computer Use are both designed this way, with a small, focused toolset. In one Claude Academy example, Claude Code added a test using calls that read files, updated a file and ran tests. Computer Use tests web applications with actions such as `screenshot`, `left_click` and `type`. These agents handle complex problems by running their few tools in a loop, which lets them correct course and refine their work along the way.